A safety review of Claude Sonnet 5 calls for material that the model's prices and token limits do not supply: its safety evaluations, and the decisions taken about deploying it. Anthropic presents both in one document dedicated to the model. That document is the Claude Sonnet 5 system card, and a reviewer can open it at https://www.anthropic.com/claude-sonnet-5-system-card.